**Troubleshooting: Claude Tag doesn't answer a direct message**

*Applies to Claude Tag, Claude working in Slack, on Team and Enterprise plans.*

**Check the organization switch first.** `Enable Claude Tag` sits at the top of the Claude Tag admin page (the earlier admin page labels it `Enable Claude Tag for your organization`). When it is off, everything stops, direct messages (DMs) included. An Owner of the Claude organization can turn it on.

**If the message is a one-to-one DM,** four conditions must all be true:

1. `Allow direct messages` is on, on the Claude Tag page.
2. The sender has connected a Claude account. Alternatively, in a workspace where Claude Tag is on, the sender is a full workspace member (not a Slack guest) who is still within the limited time the organization pays for.
3. `Who can tag Claude`, also on the Claude Tag page, includes the sender. This setting covers DMs too.
4. On Enterprise Grid only, the sender's home workspace is paired.

**If the message is a group DM,** check the same `Allow direct messages` toggle and `Who can tag Claude` setting, because no setting covers group DMs alone. Confirm also that Claude Tag isn't switched off for the workspace, which stops group DMs there.

Then look at the group itself. Claude Tag doesn't answer a group DM in these cases:

- It includes someone from another company through Slack Connect.
- It is in a workspace still set to Legacy.
- On Enterprise Grid, its members share no workspace.

**If a guest notice appeared instead of an answer,** the group DM contains a Slack guest. Outside Enterprise Grid such a group follows the guest setting, and under its default, `Restrict`, Claude Tag posts the notice.